**`slws_` compared with `T` and `E`**

`slws_` marks a Slack workspace ID issued by the Claude Tag API, a beta open only to Claude Enterprise organizations. It is the workspace's `id`, and it is what `slack_workspace_id` holds in request bodies and responses. The same workspace also has Slack's own ID, which starts with `T`, or with `E` for an Enterprise Grid. That one appears in `slack.workspace_id` and is the value for the `slack_workspace_id` query parameter. Since Slack's API calls a workspace a team, Slack's own workspace ID is the team ID.